**Q: Which clicks in the Verification Portal should make me slow down during EFS setup?**

Three of them. While setting up Enterprise Frontier Safeguards (EFS) for customers on Claude Platform, these choices at portal.anthropic.com are hard or impossible to reverse:

- **Customer use.** Once it's selected, you can't switch back from it yourself.
- **Internal organization.** The setup steps on the EFS card can create or link the organization for your company's own Claude use, and the link is permanent.
- **PHI confirmation.** Stating that an organization doesn't process protected health information (PHI) rules out HIPAA readiness for that organization.

Settle all three answers with the right people at your company before the Organization Admin opens the portal.